`inferenceGatewayAutoModeServerChecks` is the key behind **Server-side Auto mode checks** in a Claude Desktop LLM gateway deployment. To switch it back on, an administrator waits until the Auto mode test on a device passes, then sets the key to `true` in every place where it was set to `false`. Users then quit and reopen Claude Desktop and start new sessions. If the setting was turned off to keep session details from the model provider, keep in mind that the provider's review sends those details to both the gateway and the provider.